**"This organization doesn't allow signing in without an API key": do I need to put my key back?**

*Got this from `ant auth login --profile admin --admin` right after unsetting it.*

Leave `ANTHROPIC_API_KEY` unset, since the SDK and the `ant` CLI use the key and not the token while it is set. The fix for this message is to rerun the admin sign-in commands with `--scope "org:admin"` in place of `--admin`:

```bash
ant auth login --profile admin --scope "org:admin"
export ANTHROPIC_AUTH_TOKEN=$(ant auth print-credentials \
  --profile admin --access-token)
```

The resulting token can manage your organization through the Claude Admin API, including Workload Identity Federation resources. It cannot call Claude, so it won't serve for inference.